An on-call engineer, Rafael, needs to read one of an agent's saved notes from a terminal during an incident. He has AWS credentials in his shell and wants a single command that works against Amazon Bedrock.

The Claude API's Retrieve a Memory endpoint returns one memory, a text document in a memory store. On Amazon Bedrock, the documented curl call authenticates with AWS SigV4 request signing:

```bash
curl https://bedrock.$AWS_REGION.amazonaws.com/anthropic/v1/memory_stores/$MEMORY_STORE_ID/memories/$MEMORY_ID \
    -H 'anthropic-version: 2026-10-21' \
    -H 'anthropic-beta: managed-agents-2026-04-01' \
    --aws-sigv4 "aws:amz:$AWS_REGION:bedrock" \
    --user "$AWS_ACCESS_KEY_ID:$AWS_SECRET_ACCESS_KEY" \
    -H "x-amz-security-token: $AWS_SESSION_TOKEN"
```

Rafael sets the region, the store ID (`memstore_...`), and the memory ID (`mem_...`). The `--aws-sigv4` option names his region and `bedrock`, `--user` passes the access key ID and secret access key, and the `x-amz-security-token` header carries the session token.